**Q: A colleague told me that giving Haiku an Opus advisor more than doubled its BrowseComp score. That sounds like a lot. Did it really?**

Your colleague is right. In the BrowseComp evaluation Anthropic reported on April 9, 2026, Haiku 4.5 scored 19.7% on its own and 41.2% with Opus 4.6 as an advisor, which is more than double. This is Anthropic's advisor strategy: Haiku 4.5 acts as the executor that carries out the task, and it consults Opus 4.6 for guidance. The scores are based on 1,266 problems with one attempt per problem. Thinking was turned off, and the runs had web search and web fetch tools. The Haiku 4.5 advisor run did not use Anthropic's suggested system prompt for coding.